A buyer learns that a steel shipment will arrive late and needs to know who is hurt by the delay and how to recover. Anthropic used this kind of scenario, a shipment that slips by two weeks, to illustrate Infor's plugin for Claude, which lets teams make changes in Infor from Claude. In the example, given in the November 12, 2026 announcement of Claude for Manufacturing, the buyer first asks Claude which customer orders are affected and how much steel other sites have. Action comes only after that. Once the buyer approves, Claude can release a purchase order to another supplier and reschedule the affected production in Infor. Claude's access follows the buyer's Infor permissions, so what it can reach in Infor is tied to what the buyer is allowed there.